Late on a Friday, a commercial lawyer at a manufacturer hesitates over a borderline clause. Bothering the general counsel feels excessive, and the deal team is waiting. The escalation-flagger skill in Anthropic's commercial-legal plugin, from the claude-for-legal repository, has a rule for this moment: "When in doubt, escalate."

Its reasoning compares the two possible mistakes. An unnecessary escalation costs about 30 seconds of the approver's time: they read it, say "fine, proceed," and the record shows they saw it. A missed escalation means signing an unapproved term, which the skill calls a one-way door. Because these costs are not symmetric, the skill has Claude draft the escalation for a doubtful term and include a note on the uncertainty.